A `PreToolUse` hook from a plugin that can't start on the host of a Claude Desktop SSH remote session doesn't stop the action by default. The session shows `A hook of the "<plugin>" plugin gave no usable answer, so it didn't check this action.`, but only the first time. The default covers any hook that can't start on the host: the action goes ahead unless blocking the action on hook failure has been set up. A plugin's hooks aren't guaranteed to run on a host at all.